Running Claude Code in print mode with nothing piped in and no prompt on the command line ends in an error, since the command has no input to work from. Add a prompt as an argument or feed text through stdin:

```bash
claude --print "List the open TODO comments"
```

The failure belongs to the `--print` flag, and its text is `Input must be provided either through stdin or as a prompt argument when using --print`.